**What status code should my error handler expect when a user profile ID sent to Claude is badly formed? We use Google Cloud (the Google managed offering) and Bedrock.**

Expect a `400` from both. Claude Models on Google Cloud (Google managed) rejects a malformed user profile ID, the value that identifies your end customer, with a `400`. There the ID travels in the `anthropic-user-profile-id` header. Amazon Bedrock also returns a `400` for a malformed ID, on the requests that can carry a user profile ID, where it goes in the request body as `user_profile_id`.

The absence of a `400` tells you little. On these two platforms, a successful response doesn't confirm that the ID matches a user profile you created.